A second copy of a Claude API agent can appear when a run of `ant apply` (`ant` CLI 1.30.0 or later) can't tell that the agent's file was already applied. This happens, for example, on a fresh CI checkout that contains the resource files but no record of their IDs: the run plans a create where you wanted an update. The record it needs is `claude-lock.json`, so commit that lockfile next to your files. It lands in whichever directory the first apply was run from, which is why the repository root is the place to run it.